Priya runs IT for a research lab where analysts want Claude to work on code that lives on the lab's shared servers, not on their laptops. Her plan is to hand out server names on Monday and fix problems as tickets arrive.

Claude Desktop's SSH remote sessions fit the analysts' need, but the host does real work in them. For each session, Claude Desktop runs two programs on the host: a remote server and the Claude Code engine. The host therefore has to meet requirements for its operating system, shell, home directory, memory, SSH server, and network access. Priya should check each host against these requirements before users connect to it.